Add Project Tag Value, a Claude Admin API endpoint in beta for eligible Claude Enterprise organizations, handles a duplicate by returning the existing value unchanged. A duplicate here means a value already on the project tag key's list under an exact, case-sensitive comparison. If that existing value is archived, the request does not reactivate it. Callers should therefore check `archived_at` in the response, which is `null` for an active value and a datetime for an archived one.